**Once Idira SWA is registered as an issuer with Anthropic, I'm finished, right? Trusting the issuer seems like the whole job.**

The issuer is one of three Claude Platform resources. For an Idira Secure Workload Access (SWA) workload to call the Claude API through Workload Identity Federation, you need:

- a federation issuer, which registers the SWA trust domain's issuer URL
- a federation rule, which matches the workload's SPIFFE ID and the audience
- a service account, which the workload acts as

Check your access before you start, too. Whoever does the setup needs permission in the Claude Console to create service accounts, federation issuers and federation rules. The Connect workload wizard in the Console creates these resources for you.